A nurse reviewer at a Medicare Advantage plan has a new request on her desk and has been told that Claude Code can help assess it. She doesn't know what to type to start.

The `prior-auth-review-skill` from Anthropic's anthropics/healthcare repository is invoked directly with this line:

```
Use the prior-auth-review-skill
```

Its description also lists the kinds of requests it should be used for: "Review this PA request", "Process prior authorization for [procedure]", "Assess medical necessity" and "Generate PA decision". PA stands for prior authorization. The description adds that the skill fits when clinical documentation is being processed for coverage policy validation and authorization decisions. In the second phrase, she would replace the bracket with the procedure being requested. What she gets back is a draft recommendation that a professional must confirm.